All other signing at a board-game publisher goes through Google Cloud KMS, and its operations engineer would prefer that the rules-answering agent's server had no private key file on disk either.

A self-hosted Claude Managed Agents server signs agent identity tokens, which are short-lived JWTs naming an agent, with a private key that can be supplied in three ways. The file-based setting is `key_file`:

```yaml
agent_identity:
  issuer: https://agents.example.com
  key_file: /run/cma-server/agent-identity/signing-key.pem
```

Two other settings keep the private key out of files. `kms_key` uses AWS KMS or Google Cloud KMS, so it matches this publisher's setup. `key_secret` uses your secret manager, which on this server is AWS Secrets Manager, Google Cloud Secret Manager, HashiCorp Vault, or Azure Key Vault. The server's configuration reference describes both settings.